**Setting version floors for a polyglot repo. What are the minimums for the Claude Managed Agents `auto` permission policy?**

The typed SDKs have a type for `auto`, the policy where the server evaluates each tool call, from these releases:

| SDK | Minimum version |
|---|---|
| Go | 1.72.0 |
| Java | 2.63.0 |
| PHP | 0.48.0 |
| C# | 12.48.0 |

On an older release of those four, upgrade or build the request with cURL or `ant`. Python, TypeScript and Ruby pass `{"type": "auto"}` as an untyped dict, object literal or hash. Python and TypeScript type-check that value only from the release that adds it, but the wire API accepts it regardless.